A law school's academic support director worries that struggling students will use an AI tool to collect finished essays and learn nothing. She wants to know what the Law Student Plugin in Anthropic's claude-for-legal repository would actually hand them. The plugin's README answers directly: "Every output is a study scaffold, not a model answer." According to the README, the plugin structures the student's thinking, drills the student Socratically by asking questions, and flags what the student got wrong. It does not write the outline, the case brief or the essay, because doing so "would defeat the purpose." The director also asks about authorities that appear in study materials. The README says citations in those materials are tagged for verification, so a student sees that a cite still needs checking.